**`BetaToolRunner.setRequestOptions()` (Anthropic TypeScript SDK)**

`setRequestOptions()` updates the request options of the beta tool runner, for example headers or an abort signal. The new options apply to future API calls and to future tool executions. It takes either an options object or a mutator function; the function receives the previous options, so you can preserve them while changing one field.

```ts
const controller = new AbortController();
runner.setRequestOptions({ signal: controller.signal });

runner.setRequestOptions((prev) => ({
  ...prev,
  signal: controller.signal,
}));
```